**Does `client.messages.parse()` need error handling on Claude Opus 5.6? I figured structured outputs meant parsing could never fail.**

It does need handling. With structured outputs on Claude Opus 5.6, `client.messages.parse()` can raise a JSON error, and this holds for the Python SDK and the TypeScript SDK alike. Wrap the call so that your code catches parse errors and doesn't crash on them. If you are migrating from Claude Opus 5.5 or an earlier Opus model, Claude Sonnet 5.5, or Claude Sonnet 5, add this catch while you update your response-reading code, and move to the latest SDK version as part of the same work.